`with_options(timeout=5.0, max_retries=5)`, placed between `client` and `.messages.create(...)`, makes the Anthropic Python SDK send one Claude API request under its own limits. Here `timeout=5.0` means five seconds, and `max_retries=5` permits as many as five retries. The client keeps its existing settings. A complete call to `claude-opus-5-6` looks like this:

```python
import anthropic

client = anthropic.Anthropic()
client.with_options(timeout=5.0, max_retries=5).messages.create(
    model="claude-opus-5-6",
    max_tokens=1024,
    messages=[{"role": "user", "content": "Hello"}],
)
```